A museum's collections team drafted its cataloging agent with the Claude API in mind, then learned the project will go through Claude Platform on AWS, or possibly Claude Models on Google Cloud (Anthropic managed). Does the decision about where commands run still hold?

It deserves a second look. Claude Managed Agents (beta) offers a cloud environment, run by Anthropic, or a self-hosted sandbox, run by you through a worker program. Three differences apply on both platforms:

1. A self-hosted worker authenticates with the platform's credentials instead of an environment key.
2. Memory stores are usable only by sessions in a cloud environment.
3. MCP tunnels, which reach private MCP servers, are unavailable under either option because they exist only on the Claude API.

An agent that needs memory stores therefore belongs in a cloud environment. On the Google Cloud platform, self-hosting also means writing your own worker.